`server.der` and `server-encrypted.key` are what a 3D-printing bureau's build job leaves in its output folder. The developer needs to know whether they will do for Claude's connection to the print-queue tools.

The first question on an MCP tunnel in Claude Enterprise is who issues the server certificate, because the server certificate requirements apply only when the bureau does. It does, so the output must change to two PEM-encoded files:

```
tls.crt
tls.key
```

The certificate goes in `tls.crt` and the key goes in `tls.key`. The key must have no passphrase, so the encrypted copy is unsuitable. The developer switches the job to PEM output, removes the passphrase step, and renames both files. The remaining rules still hold, including a direct signature from a certificate authority that is active on the tunnel.